**How to subscribe to change notifications with `subscriptions/listen`**

These steps follow SEP-2575 ("Make MCP Stateless", Final, created 2025-06-18), a Model Context Protocol (MCP) proposal preserved as accepted; the current specification governs later changes. The `subscriptions/listen` RPC opens a long-lived channel for notifications that belong to no particular request. It takes over from the earlier HTTP GET endpoint and behaves consistently on HTTP and STDIO.

**1. Pick the notification types.** The `notifications` object has four optional fields:

| Field | Type | Delivers |
| - | - | - |
| `toolsListChanged` | boolean | `notifications/tools/list_changed` |
| `promptsListChanged` | boolean | `notifications/prompts/list_changed` |
| `resourcesListChanged` | boolean | `notifications/resources/list_changed` |
| `resourceSubscriptions` | string array of URIs | `notifications/resources/updated` |

**2. Send the request.** The params hold `_meta`, with protocol version, client info and client capabilities, plus `notifications`, which is required.

```json
{
  "jsonrpc": "2.0",
  "id": 1,
  "method": "subscriptions/listen",
  "params": {
    "_meta": {
      "io.modelcontextprotocol/protocolVersion": "<protocol version>",
      "io.modelcontextprotocol/clientInfo": { "name": "my-client", "version": "1.0.0" },
      "io.modelcontextprotocol/clientCapabilities": {}
    },
    "notifications": { "toolsListChanged": true, "promptsListChanged": true }
  }
}
```

Each type MUST be requested explicitly. This request leaves out `resourcesListChanged`, so the server MUST NOT send resource list changes. A value of `false` would have the same effect.

**3. Read the acknowledgment.** The server's first notification is `notifications/subscriptions/acknowledged`. Its `notifications` param names only the types that the server supports and has agreed to honor. If the server has no prompts, `promptsListChanged` is missing from it, so compare the acknowledged set with the one you asked for.